# Runbook: smoke-testing Claude's US regional endpoint on Amazon Bedrock

Run these checks in order after a deployment that uses `us.` model IDs on Bedrock's `bedrock-runtime` endpoint. The `us.` prefix selects a regional endpoint (CRIS), and `us-west-2` is a region that it covers.

**Step 1: shell.** The `ant` CLI takes its region from `ANTHROPIC_BEDROCK_REGION`.

```bash
ANTHROPIC_BEDROCK_REGION=us-west-2 ant messages create \
  --model us.anthropic.claude-opus-5-6 \
  --max-tokens 1024 \
  --message '{role: user, content: "Hello, world"}'
```

**Step 2: Python job.** `AnthropicBedrock` receives the region as an argument.

```python
from anthropic import AnthropicBedrock

client = AnthropicBedrock(aws_region="us-west-2")
message = client.messages.create(
    model="us.anthropic.claude-opus-4-6-v1",
    max_tokens=256,
    messages=[{"role": "user", "content": "Hello, world"}],
)
```

**Step 3: Go service.** Import `github.com/anthropics/anthropic-sdk-go` and its `bedrock` package. `bedrock.WithLoadDefaultConfig` draws on the default AWS credential provider chain.

```go
client := anthropic.NewClient(
	bedrock.WithLoadDefaultConfig(context.Background()),
)

message, _ := client.Messages.New(context.Background(), anthropic.MessageNewParams{
	Model:     "us.anthropic.claude-opus-4-6-v1",
	MaxTokens: 256,
	Messages: []anthropic.MessageParam{
		anthropic.NewUserMessage(anthropic.NewTextBlock("Hello, world")),
	},
})
```

**Step 4: Rust worker.** The builder lives in `anthropic::platforms::bedrock`. Confirm that the `default_header` line is present, since models numbered 4.6 or lower require it.

```rust
let client = bedrock::ClientBuilder::from_env()
    .region("us-west-2")
    .default_header("anthropic-version", "bedrock-2023-05-31")
    .build()?;

let params = MessageCreateParams::builder()
    .model("us.anthropic.claude-opus-4-6-v1")
    .max_tokens(256)
    .messages([MessageParam::user("Hello, world")])
    .build();
let message = client.messages().create(params).await?;
```

The same Rust client also accepts `global.anthropic.claude-opus-4-6-v1` for the global endpoint.

**If an SDK step returns a 400 error:** look at the API version being sent. Steps 2 to 4 call Claude Opus 4.6, which belongs to the models numbered 4.6 or lower that lack support for `2026-10-21` on Bedrock, and the latest SDK sends that version by default. For Python, `pip install -U "anthropic[bedrock]<2"` installs the last major version before it. Keep the Go SDK pinned to an earlier version too.